A developer whose MCP App view (a rendered instance of the app's UI) is open in Claude's side panel might try to enlarge it to fill the chat area by asking for `fullscreen`. That request doesn't move anything: the view remains in the panel next to the conversation. The result still matches the request, since the returned `mode` reads `fullscreen`, the name Claude uses for both the side panel and full screen. This is how the MCP Apps SDK's `requestDisplayMode` method behaves when a side panel view requests `fullscreen`.